Break reminders and quiet hours are boundaries that a Claude user chooses for themselves, and they are separate from the usage limits of the user's Claude plan. A break reminder nudges after a set amount of daily time, and quiet hours add light friction during reserved windows. The user can always continue past either one. Both are in beta on the Free, Pro, Max, and Ultra plans.